**Recognizing a browser action in a Claude Messages API tool call**

To tell that a tool call in the Claude Messages API is a browser action, check for `type: "tool_use"` together with `toolset_name: "browser"`. The `name` field then says which action was requested, for example `screenshot`, `left_click` or `find`, and the shape of `input` depends on that action. Each such block also carries a string `id` and a `caller` of type `ToolUseCaller`. These blocks are the variants of the `BrowserToolUseBlock` union, and the screenshot variant looks like this:

```
BrowserScreenshotToolUseBlock
  type: "tool_use"
  id: string
  caller: ToolUseCaller
  input: BrowserScreenshotInput
  name: "screenshot"
  toolset_name: "browser"
```